**Q: I maintain our repo and figured I'd commit `"axScreenReader": true` to `.claude/settings.json` so Claude Code is accessible for a colleague who uses NVDA. Will that work?**

It won't. Project settings can't turn on Claude Code's screen reader mode. In a project's `.claude/settings.json` and `.claude/settings.local.json`, Claude Code ignores the `axScreenReader` key, and it also ignores a `CLAUDE_AX_SCREEN_READER` value placed under `env`. Both are ignored whatever their value.

Your colleague needs to enable the mode personally: start with `claude --ax-screen-reader`, set `CLAUDE_AX_SCREEN_READER` to `1` in the shell, or add `"axScreenReader": true` to their user settings file.